A currency trader is thinking of funding in a low-rate currency and holding a higher-rate one. The rate gap looks attractive, but he wants to know which time horizon pays best for the risk and whether the options market is flashing a warning.

FX Carry Trade, in the FX & Macro group of the LSEG plugin for Claude, is the matching workflow. The listing describes three parts. It evaluates carry opportunities with spot and forward curves. It maps carry-to-vol ratios, carry measured against volatility, across tenors, which lets him compare maturities. It also assesses vol skew for risk signals, which speaks to his question about options pricing. The data and analytics come from LSEG, and the plugin is designed for traders and other professionals with active LSEG data entitlements.